Dmitri is proofreading the annual report of a farming cooperative. One page says "e-mail" and "web site", another says "email" and "website", and an agronomist has written "the data are" throughout her chapter.

The preferred terms list in the brand-review skill of Anthropic's Marketing plugin, a table that pairs terms to use with their incorrect alternatives, has an entry for each. It uses "email" with no hyphen instead of "e-mail". It uses "website" as one word instead of "web site". It treats data as singular, "data is" rather than "data are", unless the publication requires the plural.

Following that list, Dmitri standardizes the first two everywhere. The third depends on the condition: if the report has no rule demanding the plural, he changes the chapter to "data is", and if it has such a rule, the agronomist's wording stays.